Factory's Droids, the Claude-powered agents of the Factory autonomous software engineering platform, operate in five named places: the terminal, the IDE (integrated development environment), the web, the desktop and CI/CD (continuous integration and delivery or deployment pipelines). Factory's Claude Marketplace listing also says where the agents get their context. Droids draw it from repositories and from tools that have been connected to Factory.